Customers of a catering company sometimes receive a quote with no supplier prices in it. The quoting backend uses `claude-opus-5-6`, emails out any well-formed JSON that comes back, and checks supplier prices through a tool that takes minutes.

That tool is async on the Claude Messages API: the backend answers with a `tool_result` whose `status` is `"running"` and sends the prices later. Structured outputs are supported with async tools, but Claude can end its turn while a call is still running. A JSON response therefore isn't always the final answer.

There are two fixes. Add a field to the schema that says whether the work has finished, and email only when it has. Or check the backend's own list of running calls before treating the response as final; the API doesn't report which calls are running.